Modernizing legacy systems, parsing through data, and shipping features across codebases made up of multiple services are among the tedious, time-consuming jobs that developers began delegating to a command-line agent, all while linked to their most critical business systems. Anthropic's April 2026 article about Claude Cowork dates that agent's arrival to 2025 and names it as Claude Code.